**Where the server's path goes when tunneling an MCP server**

An MCP server inside your network answers at `/mcp`, and that path has to be written somewhere. The route in a Claude Enterprise MCP tunnel is the wrong place, since its internal URL is limited to `scheme://host:port`:

```yaml
docs: http://docs-mcp.example.corp:8080
```

Put the path at the end of the address given to claude.ai, after the route name and the tunnel domain copied from the tunnel's page. The result, such as `https://docs.abc123.tunnel.anthropic.com/mcp`, is the custom connector URL.